`model_changed` appears in a Claude API response's `diagnostics.cache_miss_reason.type` when cache diagnostics finds that the `model` field differs from the request it was compared with. The prompt cache is kept per model, so a different model does not share the earlier prefix. Routers, A/B tests and fallbacks are examples of logic that can select another model in the middle of a conversation. The fix is to pick one model and hold it constant for every turn of the cached conversation.